Scheduled routines in Claude Code, automations that run a prompt on a set cadence, showed two common patterns among early users, according to Anthropic's April 14, 2026 announcement. The first is backlog management: triage new issues nightly, label them, assign them and post a summary to Slack. The second is docs drift: scan merged PRs weekly, flag docs that reference changed APIs, and open update PRs.